A failed attempt to delete an external key config through the Claude API can produce one of the general HTTP errors that any method may return, or an error particular to the beta organization endpoint Delete External Key. For the endpoint-specific kind, such as `sandbox_egress_restricted` or `external_key_in_workspace_policy`, the code is found in the response body at `error.details.error_code`.